A Linux or macOS machine reached over SSH may have no browser, yet a Code session from Claude Desktop on 3P still has to sign in to AWS there. The session uses an AWS profile that lives on that host, and each user sets up their own with a command that needs no browser on the host:

```
aws configure sso --use-device-code
```

The profile has to use the account and role configured for the app's AWS SSO sign-in. The role is the IAM Identity Center permission set named in `inferenceBedrockSsoRoleName`, shown in the app as "AWS SSO role name".